**Starting voice mode on the web and Claude Desktop**

Voice mode, which lets a user speak with Claude and hear its replies, is started on the web or Claude Desktop by logging in, opening a new chat, and selecting the sound wave symbol in the lower right corner of the chat window. As the user talks, the prompt automatically populates the chat input, and Claude responds once the user finishes. Voice mode stays on until the user clicks the "Stop" button, also in the lower right corner.